Agent view in Claude Code was used by early users to navigate between separate sessions, a pattern Anthropic described on May 11, 2026. In the middle of a session, the user presses the left arrow, starts a related task or a quick codebase question, and then presses the right arrow to return to the original work. Peek, the view of a session's last turn, shows the answer when it lands.